**Keeping a staging role out of a production workspace (Claude Platform on AWS)**

Separating environments on Claude Platform on AWS is done in AWS IAM, where the workspace is the primary resource. To deny a staging role access to the production workspace, or to allow it on its own, the policy names the workspace concerned. For workspace `wrkspc_01AbCdEf23GhIj` in `us-west-2` under account `123456789012`, the reference is:

```text
arn:aws:aws-external-anthropic:us-west-2:123456789012:workspace/wrkspc_01AbCdEf23GhIj
```

This is the workspace ARN, which follows the pattern `arn:aws:aws-external-anthropic:{region}:{account-id}:workspace/{workspace-id}`.